When the opening token of a Claude API response is thinking and not an answer, one latency clock has already stopped. That clock began when the request was sent, and it makes no distinction between kinds of token: thinking ends it just as text would. The measure is time to first token, abbreviated TTFT. A low value shows that the response started early, which does not mean the user had anything usable at that point.